**What a permission callback receives and returns in the Python Agent SDK**

To judge a tool call, Python Agent SDK code is given the tool's name as a string, the call's input as a dict, and a context object. It answers with an allow result or a deny result. The module `claude_agent_sdk.types` supplies the matching classes: `ToolPermissionContext`, `PermissionResultAllow` and `PermissionResultDeny`. An `async def` function of this shape is what the `can_use_tool` option of `ClaudeAgentOptions` expects.

```python
from claude_agent_sdk import ClaudeAgentOptions
from claude_agent_sdk.types import (
    PermissionResultAllow,
    PermissionResultDeny,
    ToolPermissionContext,
)


async def custom_permission_handler(
    tool_name: str, input_data: dict, context: ToolPermissionContext
) -> PermissionResultAllow | PermissionResultDeny:
    return PermissionResultAllow(updated_input=input_data)


options = ClaudeAgentOptions(can_use_tool=custom_permission_handler)
```